Daniel administers Linux machines and spends his day in a shell. A colleague described the upcoming Model Context Protocol (MCP) inspection tool as web-based, and Daniel assumed it would have nothing for someone who rarely opens a browser.

The scope of the MCP Inspector V2 Working Group covers three front-ends, all in the `modelcontextprotocol/inspector` repository:

- The Web Inspector UI is browser-based and built on Mantine and TypeScript.
- The CLI Inspector is a command-line interface.
- The TUI Inspector is a terminal UI.

The CLI and TUI Inspectors share Inspector Core, the architecture that provides common MCP and protocol interfaces for all Inspector front-ends. Those two are the ones that match Daniel's way of working. The charter adopted on 2026-04-11 listed all three front-ends as In Progress.